**After a tool is removed, a script calls it anyway**

Take a developer who removes a tool from a session, after which a script calls that tool. The agent is given an error, nothing executes, and no event records the attempt. The outcome is identical if the agent itself makes the call. Had the tool belonged to an MCP server that the API couldn't use, the failure might have come with events. Claude Managed Agents applies these rules under async tools (beta).